**One-time instruction or repeated procedure?**

How often something is needed decides the tool, in Anthropic's advice. A procedure or body of expertise that comes up again and again belongs in a Skill, which lasts across conversations and which Claude applies proactively. A single instruction, some immediate context or a back-and-forth exchange belongs in a prompt, which is reactive and does not last. The two complement each other, with a Skill supplying the base expertise and a prompt tailoring it to the task at hand. Anthropic sets out this comparison in "Skills explained," published March 5, 2026.